A logistics company runs route-planning agents on its own Kubernetes cluster. The platform engineer keeps a calendar of everything that expires and wants to know which dates the new agent stack adds.

In a self-hosted Claude Managed Agents deployment on Kubernetes, two credentials belong on that calendar. The environment key, which the dispatcher or any other polling process presents to the server, is valid for 365 days. The dispatcher's certificate is valid for 825 days. The dispatcher is the component that polls the server for work and gives each session its own sandbox pod.

Each credential must be renewed before it expires. Because the lifetimes differ, the engineer adds two separate entries: one that comes around within a year for the key, and one inside the 825-day window for the certificate.